**Q: My agent in Claude Managed Agents wrote a report. Where did it go, and how do I find it from my app?**

Artifacts, the files an agent produces during a Claude Managed Agents session, land in `/mnt/session/outputs/`. To list them from your application, call `files.list` and pass the session's ID as `scope_id`:

```
files.list({scope_id: session.id, ...})
```

Here `session` is the session that produced the report, and the `...` stands for the call's remaining arguments. The two halves go together: `/mnt/session/outputs/` is the location on the session's side, and `files.list` with `scope_id` is how your client sees what ended up there. Keep hold of `session.id` if you plan to list the artifacts after your event loop exits.